For weeks a farm-equipment parts finder chats normally. Its developer wants to know what the reply looks like on the day a stored conversation grows past its limit, so the handler is ready.

The app uses a message thread (an append-only conversation stored by the API) with the beta `compact_20260112` threshold compaction edit and `pause_after_compaction` set to `true`, on the Claude API. Below the trigger, nothing differs from an ordinary thread. Once input tokens reach it, the API writes a summary and stops. The response has `stop_reason` `"compaction"` and holds a `compaction` block, perhaps beside others, such as blocks from server tools.

The handler should search every response for that block and inspect its `content`. A `null` value means no summary exists, so no new thread should be started from it. In that case `stop_reason` can also be `"refusal"`, if safeguards blocked the summary.